**One request, line by line: listing local sessions with cURL**

This Compliance API call asks for the local sessions (those run on Claude Enterprise users' machines) created since July 1, 2026.

```bash
curl --fail-with-body -sS -G \
  "https://api.anthropic.com/v1/compliance/apps/sessions/local" \
  -H "x-api-key: $ANTHROPIC_COMPLIANCE_ACCESS_KEY" \
  -H "anthropic-version: 2026-10-21" \
  --data-urlencode "created_at.gte=2026-07-01T00:00:00Z" \
  --data-urlencode "limit=100"
```

**The URL.** This is the list endpoint, one of three. Appending `/{session_id}` retrieves a single session's metadata, and appending `/{session_id}/messages` returns its transcript. Calls to any of the three count against the shared Compliance API rate limit alone, not the second request budget that governs remote session endpoints.

**The key.** It is a Compliance Access Key with the `read:compliance_user_data` scope, which all three endpoints require. An Admin API key gets 403 Forbidden.

**The time filter.** `created_at.gte` has three siblings: `created_at.gt`, `created_at.lt`, and `created_at.lte`. Each value is an RFC 3339 timestamp, and the UTC offset is mandatory. To close the window at the end of July, add one line:

```bash
  --data-urlencode "created_at.lt=2026-08-01T00:00:00Z"
```

With two bounds, the upper one has to fall after the lower one. Equal bounds are allowed only for the pairing of `created_at.gte` and `created_at.lte`. Any other arrangement is answered with 400 Bad Request.

**What is absent.** The command names no user and no organization because the local list offers neither filter, although the remote session list does. The reply spans every linked organization that the key can read and contains metadata only, so time bounds are the way to shrink it, and transcript text requires a separate call to the messages endpoint.